A session with memory stores attached doesn't run memory-less when its per-session `secret` is missing and memory support is enabled on the worker; in a Claude Managed Agents (beta) self-hosted environment the work item fails. The `secret` can go missing because your spawn script left it out, or because your organization doesn't have memory on self-hosted enabled. The SDK worker records the failure as `the work item carried no sessions token`, and Go code knows it as `ErrSessionMemoryNoToken`.